At a design agency, the one-person IT team is connecting Claude Desktop to the company login and has reached the form at the identity provider that asks where to send people after they authenticate. She also isn't sure whether a browser window should open at all.

The Claude Desktop on 3P key that answers both questions is `inferenceIdpAuthFlow`, named "Identity provider sign-in flow" in the app. It is an enum, available since version 2.7032.0, with two values. `browser` runs the sign-in in the system browser and is the default. `broker` runs it through the OS Microsoft Entra broker, needs Microsoft Entra ID and does not work on Linux.

She stays with `browser`, so she registers this redirect URI with her identity provider:

```
http://127.0.0.1:<port>/callback
```

If her provider is Entra, the URI to register has no port: `http://127.0.0.1/callback`.